**Q: Which model does a fork run on in Claude Code? I figured all subagents got their model the same way.**

They don't. A fork, which is a subagent that inherits the whole conversation so far, runs on the same model as its parent conversation. The parent's model carries over along with the message history, the system prompt, and the tools.

A non-fork subagent is handled by a separate mechanism: Claude Code chooses its model by following the subagent model order. A custom subagent definition can also carry a `model` field in its frontmatter, with a value such as `sonnet` or `inherit`. So if you want to know what a fork is running on, look at the parent conversation's model.